The account skill in the Turbooffice plugin for Claude deals with the user's own TurboOffice account, not with a real estate deal. Its subjects include the plan, the trial and what it costs, who pays for it and what is limited. It also covers setup that is still open, such as association forms (GAR is one example), a license or the AI assistant.